**Q: My config file is a symlink into a dotfiles folder. I expected Claude Code to follow the link when writing, but it refused. How is Claude supposed to update the file?**

Claude should write to the link's target, meaning the real file that the symlink points to. Claude Code refuses a write when the path is itself a symbolic link, and it reports:

```
Refusing to write <path>: it is a symbolic link. Write to the link's target path instead
```

Here `<path>` is the link that Claude tried to write to. In your setup, find the file's actual location in the dotfiles folder and have Claude write to that path.